# Troubleshooting: The Anthropic Java SDK Rejects Your Jackson Version

**Symptom.** An application using the Anthropic Java SDK throws an exception at runtime because the SDK detected an incompatible version of Jackson, the library it uses to serialize and deserialize JSON.

**Likely cause.** The SDK pulls in Jackson 2.19.4 by default and is compatible with 2.13.4 or higher. One way to end up outside that range is a Maven or Gradle configuration that overrides the default version.

**Fix.** Check which Jackson version your build resolves and raise it to at least 2.13.4. Upgrading also matters for a second reason: older Jackson releases have bugs that can affect the SDK. The SDK does not work around all of them, and it expects you to move to a newer Jackson in those cases.

**If the check seems wrong.** When you are certain that your version is compatible, you can turn off the check with `checkJacksonVersionCompatibility` on `AnthropicOkHttpClient` or `AnthropicOkHttpClientAsync`. Correct behavior is not guaranteed once the check is disabled.

**Getting more output while you investigate.** The SDK's logging is controlled by an environment variable named `ANTHROPIC_LOG`. Setting it to `info` enables logs:

```bash
export ANTHROPIC_LOG=info
```

The `debug` value is more verbose:

```bash
export ANTHROPIC_LOG=debug
```

**A separate build concern: ProGuard and R8.** The SDK uses reflection, yet it remains usable with both tools. The `anthropic-java-core` artifact is published with a configuration file of keep rules, which ProGuard and R8 should find and apply on their own. If your build does not pick them up, copy the keep rules in manually.